A narrow phone at 320pt and a tablet both have to display the same MCP App when Claude runs on mobile, so a layout locked to one width is the wrong choice. Content that reflows handles the whole range. Side margins use up scarce screen space, and the app should span the full width instead. On devices with a notch, the interface should stay mindful of the safe area. Together these make up the mobile viewport and layout guidance for MCP Apps.